**Claude Code 2.1.246: permission changes**

Version 2.1.246 of Claude Code, Anthropic's agentic coding tool for the terminal, made two additions related to permissions. It began showing a startup warning for Bash allow rules that place a wildcard before the subcommand, as in this rule:

```
Bash(git * main)
```

The warning exists because such a rule also matches options inserted before the subcommand. The release also gave `/permissions` a new Auto mode tab, where users can view and edit the auto mode classifier rules.